Email List Growth - Automations.app describes, in its Claude marketplace listing, several channels for capturing newsletter subscribers. These are social DMs (direct messages), comment keywords, QR codes, offline events, quizzes, referrals and blog traffic. The set mixes online routes, such as blogs and social messaging, with offline events, so the plugin's stated reach extends beyond signup forms on a website.